**Briefing: What the TwinMind Connector Gives Claude**

*Subject.* TwinMind is a meeting memory app with a connector in the Claude marketplace. The connector is the piece that lets Claude reach a user's TwinMind meeting records.

*Account.* A user connects with the TwinMind account that they already hold.

*Tools.* Four tools come with the connector, named `fetch`, `search`, `summary_search` and `todo_search`.

*Action items.* One of the connector's capabilities is the retrieval of tasks and action items. Claude can bring up whatever was assigned to the user, and the scope covers all of that user's meetings. Someone who attended several meetings in a week could ask Claude for their assignments and have items drawn from across those meetings.

*Search.* Claude can also look through meeting notes and summaries. TwinMind's listing illustrates this with the question "What did we decide about the Q4 launch?", and the answer to such a question is grounded in the user's actual conversations.

*Full context.* For longer pieces of work, Claude can fetch complete summaries and transcripts of meetings. Three uses are named for this material: drafting follow-ups, recapping decisions, and preparing the user for an upcoming call.